**Sessions on the machine that holds the environment secret**

Claude Code cloud sessions can end up running on the same host that stores a self-hosted environment's secret. That host is the one running the orchestrator, which handles spawn requests for on-demand runners. Sessions land there when the runner process is launched by the hook itself, since the hook executes on that machine. The hook concerned is `spawn-runner`, part of self-hosted environments, which Team and Enterprise plans have in public beta.